`CLAUDE_CODE_PLUGIN_DIR_WATCH` controls whether a Claude Code mod reloads when its code changes. With the variable unset, the behavior depends on where the mod lives. Mods in skills directories reload in sessions that take more than one prompt, non-interactive sessions included. Mods in `--plugin-dir` directories reload only in interactive terminal sessions. Setting `1` makes the `--plugin-dir` mods reload as skills-directory mods do, and `0` turns reloading off everywhere. It requires Claude Code v2.1.287 or later.

```bash
export CLAUDE_CODE_PLUGIN_DIR_WATCH=1
claude
```